**Allow a whole domain except one subdomain**

*Can Claude Tag reach all of a vendor's subdomains except their upload host? And would the same trick cut off GitHub?*

The first part works. A domain block stops requests that the channel's sandbox sends through Agent Proxy to a host the channel would otherwise be able to reach. In a single bundle you can allow `*.example.com` and block `uploads.example.com`.

GitHub is an exception. In an Anthropic-hosted environment, git operations and GitHub API requests travel through a separate GitHub proxy, so a domain block has no effect on them. Sessions behind a self-hosted Agent Proxy have their own limits on blocking GitHub hosts, so check those before relying on a block there.